Kenji Mendoza has the correct key, with write permission at the organization level, and still sees HTTP 403 when he tries to create an access set for Claude in his hospital network's IT Slack workspace.

Some refusals from Create Bundle in the beta Claude Tag API come from organization settings instead of the key. A Bundle here is a named set of access Claude can use in Slack, and three such codes can appear in `error.details.error_code`, all with status 403:

- `claude_tag_writes_not_enabled` says that changes through the Claude Tag API are not enabled for the organization.
- `compliance_configuration_restricted` says that the organization's compliance configuration does not let Claude Tag store anything new.
- `remote_sessions_not_enabled` says that remote sessions are not enabled for the organization.

Reading the code tells Kenji which organization setting is blocking the call.